Capping spend or request rates with custom limits, grouping API keys, seeing usage per project, and deciding access by user role all became possible in Anthropic's Developer Console through one addition. A team running a chatbot and a separate summarization tool on the Claude API, for example, could track what each project used. The feature that brought these controls is called Workspaces, and Anthropic added it on September 10, 2024.